A biotech equity researcher knows eight companies in his field and wants a wider view without unrelated businesses creeping in. The funding-digest skill in the S&P Global plugin widens a sector list by looking up competitors, using only the seed companies that resolved and are operating:

```
get_competitors_from_identifiers(identifiers=[resolved_seeds], competitor_source="all")
```

The new names are not accepted as they come. The skill has Claude validate them with the same triage applied to the seeds:

```
get_info_from_identifiers(identifiers=[new_competitors])
```

Claude then filters by `simple_industry`, keeping companies whose value matches the target sector, and drops any unresolved names or subsidiaries. For the researcher, a competitor stays on the list only if it resolves, is not a subsidiary, and matches his sector.